Between shifts, a nurse named Alicia wants to set up her assistant so it can pay for things she orders later in the week. She has a few minutes and needs to know where to begin.

The thing to connect is Shop Pay, Shopify's wallet, which lets Claude Duet pay for purchases she approves. Claude Duet is a research preview for Pro and Max plans in the US. The setup happens inside Claude Duet:

1. Select your avatar.
2. Select the option to connect payments and choose Shop Pay. On mobile, you can select it from the recommended connectors list instead.
3. Sign in to your Shop Pay account and approve access.

Alicia shouldn't search the connectors directory, since Shop Pay isn't listed there. It also isn't available in Claude, Cowork, or Claude Code for now.